**When a trial formally tests more than one endpoint**

More than one primary endpoint means a separate hypothesis statement for every one, plus a specified multiplicity adjustment. Key secondary endpoints need hypotheses only where formal testing is planned, and the protocol must then say whether testing them depends on a significant primary result. These are the instructions for drafting statistical hypotheses (protocol Section 9.1) in the clinical-trial-protocol skill, part of Anthropic's anthropics/life-sciences repository.